After a manifest update, Fatima's research team found only one model left in the Claude Office add-in's picker. She had meant to add a model, so she listed just the new one.

The key she set, `available_models`, overrides the model picker. When it is set, users see exactly the models listed, in the listed order, and nothing else. It replaces the retired `disabled_models` / `additional_models` pair, but it does not take additions or removals: because it is an override, it must include every backend model users should keep.

Fatima's fix is to write out the full list:

```bash
available_models='claude-opus-4-8,claude-sonnet-5'
```

If she would rather not control the list at all, she can leave the key unset or empty, and the picker is unchanged.